**Why CI cannot upload into a Git-synchronized marketplace**

Uploads are not accepted by a plugin marketplace that is synchronized from Git. A team in a Claude Enterprise organization that wants its CI pipeline to upload each tagged build through the Plugins API, and to decide when a build is served, needs a different destination. The plugin has to be organization-owned, and the pipeline's key has to carry the `read:plugins` scope as well as the `write:plugins` scope. The marketplace type that supports this workflow is `manual`.